To see every version that an agent has accumulated, or to archive an agent, a Claude Managed Agents user needs the agent's id, which the launch-your-agent skill stores as `AGENT_ID`. Reading the version list is a `GET` request to `/v1/agents/$AGENT_ID/versions`. Archiving uses a different verb, a `POST` to `/v1/agents/$AGENT_ID/archive`. Both paths sit on the API host `https://api.anthropic.com`.